Tool definitions take part in prompt caching too when the Claude API is called from C#. The SDK gives them the same property that a system prompt's `TextBlockParam` has, reached as `Tool.CacheControl`. For a setting at the level of the whole request, the property appears once more on the request parameters as `MessageCreateParams.CacheControl`.